**Q: I found the anthropics/skills repo on GitHub. Is that where the Agent Skills standard is officially explained?**

Not quite. The GitHub repository anthropics/skills holds Anthropic's implementation of skills for Claude, meaning the folders of instructions, scripts and resources that Claude loads for specialized tasks. A note at the top of its README draws this distinction and sends readers who want information about the Agent Skills standard to a separate site, agentskills.io. The repository does include a `./spec` folder with the Agent Skills specification, alongside its example skills and a template. For background on the standard as such, though, agentskills.io is the address that Anthropic's README gives.